A Claude Security plugin scan in Claude Code sizes itself to its target, so a narrow scope gets a pass proportionate to it. The standard of verification does not shrink with the scan: a thorough scan covers more ground, but each finding that a quick scan does report has cleared the same verification bar. If the target has nothing in it, no scan is run, and the plugin says there is nothing to scan.